To find out how fast her flight delay chatbot is allowed to look things up online, a developer has been firing ever larger bursts of requests and noting when they start to fail. The failures show up as `too_many_requests`, the error code that Claude's web search tool returns inside a 200 response when a rate limit is exceeded.

The experiment is unnecessary. An organization's web search rate limit is displayed on the Rate limits page in the Claude Console, at https://platform.claude.com/spending/rate-limits. If the number is too low for holiday traffic, the same page is where she contacts sales to request a higher limit.

The limit is also worth checking before large offline jobs. The Message Batches API throttles web search requests for each organization, so batches with many searches might take longer to finish.